To grant a member a $500.00 limit when approving their spend limit increase request through the Claude API, send 50000, because the value is counted in minor currency units (cents in the case of USD). It goes in quotes as a decimal string, must be a whole number, and cannot be negative. The figure is the new per-user limit itself. The field that carries it is `amount`, in the body of the beta Approve Spend Limit Increase Request endpoint.

```json
{ "amount": "50000" }
```